`POST /v1/skills` is the Create Skill operation of the Claude Platform Skills API. It creates a new skill, and its path carries no ID segment.

```
POST /v1/skills
```

The same path with the `GET` method lists skills, so the HTTP method is what separates creating from listing. Adding a version to a skill that already exists is handled elsewhere, by `POST /v1/skills/{id}/versions`.